# Choosing Between Two Claude Academy Courses for pK-12 Educators

Claude Academy has two related courses for pK-12 educators: AI Fluency for pK-12 Educators, which is the main course, and AI Fluency for pK-12 Train the Trainer. The choice depends on whose fluency you are trying to build.

**You want to use AI well in your own practice.** Take AI Fluency for pK-12 Educators. It supplies the foundation: the 4D Framework, the guardrails, and the judgment to apply AI well in your own work.

**You have finished the main course and want to lead colleagues.** Take AI Fluency for pK-12 Train the Trainer. This course turns the foundation you already hold outward and equips you to facilitate an AI fluency session of your own for fellow educators.

**You want to lead colleagues but have not taken the main course.** Begin with AI Fluency for pK-12 Educators anyway. The Train the Trainer kit assumes that its facilitator has already built their own fluency, so the main course comes first.

**You are unsure what the trainer course involves.** Its introductory lesson has an estimated time of about 5 minutes. By the end of it you can see how the kit connects to AI Fluency for pK-12 Educators, understand why educator voice belongs at the center of AI decisions, and know what is in the kit and how to use it to run your own session.

| Your situation | Where to start |
|---|---|
| Main course not yet taken | AI Fluency for pK-12 Educators |
| Main course completed, ready to facilitate | AI Fluency for pK-12 Train the Trainer |